**Dropping a header from an inherited script**

Lena took over a script at an engineering firm that lists who has been given a member-owned Plugin. Every request carries `anthropic-beta: ce-plugins-2026-09-01`, and she wants to know if she can remove that line while tidying up.

She can. On List Plugin Shares in the Claude Plugins API, that header is accepted but not required, so the old script keeps working as written. The rule to respect is that a request without the `anthropic-beta` header must send `anthropic-version`. Her revised call is:

```bash
curl https://api.anthropic.com/v1/organizations/plugins/$PLUGIN_ID/shares \
    -H 'anthropic-version: 2026-10-21' \
    -H "Authorization: Bearer $ANTHROPIC_API_KEY"
```

Removing both headers is not a valid option. The Plugins API is available only to Claude Enterprise organizations, which her firm is.